**`Ctrl+X Ctrl+K`, `Ctrl+X Ctrl+E` and rebindable actions in Claude Code**

`Ctrl+X Ctrl+K` became the "stop all background agents" keybinding in Claude Code 2.1.83 (March 25, 2026). It replaced `Ctrl+F`, which had been shadowing readline's forward-char command. `Ctrl+X Ctrl+E` was added in the same version as an alias for opening the external editor; it is the readline-native binding, and `Ctrl+G` still worked. The actions `chat:killAgents` and `chat:fastMode` also became rebindable through `~/.claude/keybindings.json`.